**Using a gcloud access token to list a vault's credentials**

An access token from the `gcloud` command line authenticates the request when a vault's credentials are listed through Google Cloud. The shell substitutes the token into the `Authorization: Bearer` header. The project ID, workspace ID and vault ID all go into the URL path, with `locations/global` between the first two.

```bash
curl https://claude.googleapis.com/v1/projects/$ANTHROPIC_GOOGLE_CLOUD_PROJECT/locations/global/workspaces/$ANTHROPIC_GOOGLE_CLOUD_WORKSPACE_ID/invoke/v1/vaults/$VAULT_ID/credentials \
    -H 'anthropic-version: 2026-10-21' \
    -H 'anthropic-beta: managed-agents-2026-04-01' \
    -H "Authorization: Bearer $(gcloud auth application-default print-access-token)"
```

The command shows how the Claude API's beta List Credentials endpoint is invoked on Google Cloud (Anthropic managed).